`ToolError` and `ToolFailure` are the classes that contributors to Anthropic's Computer Use Demo quickstart are told to use for handling errors. The same coding standards, kept in the `anthropics/claude-quickstarts` repository, cover two structural choices as well: dataclasses are used for structured data, with examples in `tools/base.py`, and abstract base classes (ABC) are used for defining interfaces.